**Two replies that look like a block but aren't**

Consider an AI security server, the service that gives Anthropic verdicts under Inference hooks (Claude Enterprise only), that tries to reject a request with HTTP 403, or with HTTP 200 and `{"action": "block"}`. Neither counts as a deny. The first has a non-200 status, and the second uses a value other than `allow` or `deny`. The organization's failure handling setting decides the outcome in place of a verdict, so the request may go ahead uninspected. A real rejection is HTTP 200 with `{"action": "deny"}`; anything short of a parseable 200 verdict is called a webhook failure.